**Our CI runs Claude Code through GitHub Actions. How do I send those requests via the company's LLM proxy?**

Set environment variables on the action's step. Claude Code GitHub Actions reads `ANTHROPIC_BASE_URL`, `ANTHROPIC_API_KEY`, and `ANTHROPIC_CUSTOM_HEADERS` from the environment, so routing through an LLM gateway means putting the base URL and credential in an `env` block:

```yaml
steps:
  - uses: anthropics/claude-code-action@v1
    env:
      ANTHROPIC_BASE_URL: https://llm-gateway.example.com
      ANTHROPIC_API_KEY: ${{ secrets.GATEWAY_API_KEY }}
```

This form suits a gateway that expects the key in the `x-api-key` header. A bearer-token gateway needs `ANTHROPIC_AUTH_TOKEN` set to the same gateway key in addition. Delete any `anthropic_api_key` input from the step, since it overrides `ANTHROPIC_API_KEY`.